# Decision Guide: MCP Specification, Extension, or Neither?

You have an idea for the Model Context Protocol (MCP). Four of MCP's design principles help you decide where it belongs.

**Can resources, tools and prompts already express it?**
If so, it does not call for a protocol feature. Those three are MCP's foundational primitives, and "composability over specificity" declines additions for use cases that can be constructed from them. The benefit is a small surface area and simple implementations. When a pattern emerges from that kind of construction, an extension can capture it, as MCP Apps and Tasks do.

**Is the pattern new and unproven?**
Try it in an extension first. "Standardization over innovation" means that MCP looks for conventions working across multiple implementations and writes those down, in preference to inventing paradigms whose adoption is only hoped for.

**Would it be a second way to solve a problem that MCP already solves?**
Expect resistance. "Convergence over choice" holds that each problem should have one solution in MCP, because parallel approaches fragment the ecosystem. The protocol accepts harder decisions upfront in exchange for cohesion. Extensions serve as the testing ground for convergence, and the specification is where the chosen path is committed.

**Is it worth supporting permanently?**
"Stability over velocity" treats each addition as a permanent commitment and as a cost that client implementers must carry. In a protocol as widely adopted as MCP, adding is easy while removing is close to impossible, so MCP moves deliberately and optimizes for decades, not quarters. A "no" today keeps the door open, and a "yes" shuts it forever.